**The Event Access tag of the Zoom Events API**

Event Access groups five operations on event access links, as listed in the Events reference of the partner-built Zoom plugin in Anthropic's `knowledge-work-plugins` repository. Two act on an event's collection of links and three act on one link identified by `accessLinkId`:

```
GET    /zoom_events/events/{eventId}/access_links                 getEventAccessLinks
POST   /zoom_events/events/{eventId}/access_links                 createEventAccessLink
GET    /zoom_events/events/{eventId}/access_links/{accessLinkId}  GetEventAccessLink
PATCH  /zoom_events/events/{eventId}/access_links/{accessLinkId}  updateEventAccess
DELETE /zoom_events/events/{eventId}/access_links/{accessLinkId}  deleteEventAccessLink
```